Beta is the status a team will meet wherever it deploys persistent memory for a Claude agent. Picking Amazon Bedrock over the Claude API doesn't change it, nor does choosing Claude Platform on AWS or Claude Models on Google Cloud (Anthropic managed), and no model is an exception. The feature that supplies this memory on all four platforms is memory stores, available through the Managed Agents API.